`claude remote-control`, which has the alias `claude rc`, starts Claude Code's Remote Control in server mode when you run it in a project directory.

```bash
claude remote-control
```

The process keeps running in the terminal and waits for remote connections from claude.ai/code or the Claude mobile app. It displays a URL for connecting from another device, and pressing spacebar brings up a QR code for quick access from a phone. During an active remote session, the terminal reports connection status and tool activity.